Rafael, who looks after his team's build pipeline, wants to watch for a few weeks how each commit's load numbers differ from the last release before he lets them block a merge.

The MCP Inspector CLI supports both stages. Adding `--load-baseline baseline.json` to a load run prints a comparison with that saved summary on stderr, after the run's own summary, one line per figure. `--quiet` drops those lines, so he leaves it off while observing. Without `--load-max-regression`, the comparison only reports.

When he is ready to enforce it, he sets a budget:

```bash
mcp-inspector --cli <server> --method tools/call --tool-name search \
  --tool-arg query=mcp --load --load-duration 30 \
  --load-baseline baseline.json --load-max-regression 10%
```

A figure worse than the baseline by more than the budget now exits `10` with the code `load_regression`. If the run also sets absolute thresholds, such as `--load-max-p99`, those are judged first.